The Rung column on the internal sheet of quote-build, a Claude for Manufacturing skill, gives an operation's position from 1 to 4 on the hours ladder. The ladder ranks sources of machine hours, best first: a routing is rung 1, closed-job actuals rung 2, geometry-derived hours rung 3, and stated assumptions rung 4. Where a higher rung was refused, the column also says "why not higher", for example a superseded routing, actuals flagged `probable_standard`, or an unconfirmed model.